A two-person studio sells a meditation app on iPhone, Android phones and in the browser. Their backend engineer spends most of the day writing code in Claude Code and is tired of switching away from it whenever a question about purchases comes up. She wants to handle the purchase side from the same place she writes the code.

The RevenueCat plugin, listed in the Claude marketplace at claude.com/marketplace/plugins/revenuecat, is built for this. It lets developers manage their RevenueCat in-app purchase backend directly from Claude Code. All three of the studio's targets are covered, since the plugin supports iOS, Android, and Web platforms. Its marketplace tagline reads "Set up RevenueCat, integrate it, and access data."